At a lab meeting, a principal investigator asks her student a pointed question: when you adapt the atlas model to our samples, which parts stay fixed and which parts change?

The student can answer from `scarches_mapping.md`, the scArches reference in the scvi-tools skill of Anthropic's bio-research plugin. scArches maps new (query) data onto a pre-trained reference model, and the query model is created with one call:

```python
query_model = scvi.model.SCVI.load_query_data(
    adata_query,
    reference_model
)
```

`load_query_data` initializes the query model with the reference weights, so it does not start from scratch. According to that file, the query model inherits the reference architecture and the reference encoder weights, which are frozen by default. The decoder is the part that is fine-tuned for the query. In the workflow, this call comes after `prepare_query_anndata` has aligned the data and before training.